While discussing a bug, a litigation support engineer wants to paste a snippet of his own into an issue thread for Claude for Legal purely as an illustration, without offering it to the project. Under the project's Individual Contributor License Agreement v2.2, "submitted" is broad: it means any form of electronic, verbal, or written communication sent to Anthropic, PBC or its representatives. That includes communication on electronic mailing lists, source code control systems, and issue tracking systems managed by, or on behalf of, Anthropic for discussing and improving the Work, meaning the products Anthropic owns or manages. The definition excludes communication that the Contributor conspicuously marks or otherwise designates in writing as "Not a Contribution." He can put those words prominently on his comment.